The organization default model, set by Claude Enterprise admins for Claude Code v2.1.196 or later, is read a single time at startup. If an admin changes it while a session is open, the change waits for the next launch. When the default isn't configured to override user selection, the first interactive launch after the change can clear the `model` key from the member's user settings once, which lets the new default apply.